**Does my agent's budget limit calls made with a trusted organization's key?**

*We trusted another team's org so its key works in our Managed Agents sandbox. I figured the budget and approvals make it fine to leave there.*

No. In Claude Managed Agents (beta), the agent's tool settings, approvals, and budget don't apply to calls made with a trusted organization's credentials. Those calls follow that organization's data retention, encryption, and region settings. Malicious code in a sandbox can also send your data to a trusted organization.

Trusting an organization lets its API keys and access tokens work in your `limited` cloud sandboxes when code has to use them, but they aren't meant to be kept there. Move their remaining calls out of the sandbox and remove the keys, even those stored in a vault.